A Slack user may see Claude Tag cite a page in an answer and then say it can't open that very link. The two statements are consistent. The cited content arrived as part of the results for a query, whereas opening the URL means sending a network request from the channel's sandbox to a host that must be allowed. The first action is web search, the second is a fetch, and fetching isn't part of searching.